`ENABLE_PROMPT_CACHING_1H` is a Claude Code environment variable that, when set to `1`, requests a 1-hour prompt cache TTL (time to live) instead of the default 5 minutes. It is intended for users who connect with an API key or through Amazon Bedrock, Google Cloud's Agent Platform, Microsoft Foundry, or Claude Platform on AWS. The longer TTL has a cost: 1-hour cache writes are billed at a higher rate.

```bash
export ENABLE_PROMPT_CACHING_1H=1
claude
```